A data engineer who runs Claude Code on a Linux workstation updates to version 2.1.326 and finds that a script Claude runs for her can no longer save a file into a folder under her home directory. The same script worked the week before.

The cause may be a change in Claude Code 2.1.326. Commands that run inside Claude Code's Bash sandbox on macOS, Linux and WSL stopped writing to some sensitive home folders by default in that release. If her folder is among them, the write is blocked.

She may have a way to let the write through. Some of these folders can be allowed with the `sandbox.filesystem.allowWrite` setting, placed in user settings or in managed settings. The changelog says only "some can be allowed", so the setting may not open every folder that the default covers.